**Validation in the skill-creator packaging script**

The skill-creator guide, kept in the plugin-dev plugin of the anthropics/claude-plugins-official repository, packages skills with a script called `scripts/package_skill.py`. A skill is a folder that gives Claude specialized knowledge, workflows or tools. It contains a SKILL.md file, which opens with YAML frontmatter (a metadata block in which `name` and `description` are required), and it may contain scripts, reference documents and assets. Before the script builds anything, it validates the skill automatically, so the author does not run a separate check.

Four areas are examined. The first is the YAML frontmatter, where the script looks at the format and at the required fields. Next come the skill's naming conventions and its directory structure. A third check covers how complete the description is and its quality; according to the guide, the `name` and `description` determine when Claude will use the skill. The last area is file organization and resource references.

Validation has two possible results. A skill that passes is packaged into a zip file named after it, such as `my-skill.zip`, which includes every file and maintains the proper directory structure for distribution. A skill that fails produces no package at all: the script reports the errors it found and exits. In that case the guide instructs the author to fix the validation errors and then run the packaging command a second time.